In Claude Managed Agents, the Files API works as a two-way channel between a developer's application and a session. On the way in, the developer uploads a file so that it can be used as a session resource. On the way out, the developer downloads files that the agent saved under `/mnt/session/outputs/`. The SDK methods sit in the beta namespace, shown here in TypeScript:

```ts
// Input: upload a file for use as a session resource
await client.beta.files.upload({ file });

// Output: download a file the agent wrote to /mnt/session/outputs/
const response = await client.beta.files.download(id);
```